A university research group's administrator removed a departing postdoc from the organization at noon. She then hears that the postdoc still has a coding session running, and the next day he emails that the tool won't launch on his laptop.

Both reports match how Claude Code behaves under the Enterprise Admin Console. Removing a developer from the organization makes Anthropic revoke their sign-in, and later sessions don't use the organization's connection, the provider or gateway on the console's **Connection** page. A session that's already open can keep using the connection until the developer exits it.

The failed launch happens because the postdoc didn't sign out. Claude Code doesn't start on his computer until he signs in to his own account or runs:

```bash
claude auth logout
```

Removal from the organization doesn't change provider or gateway access, so that access should be removed first.